**One bureau opted out and the whole report fails**

Kwame compiles monthly spending for a department, and one bureau has switched off cross-organization reporting on its own **Config** page. His request now returns a 400 error.

He uses a tenant usage key (beta) in Claude for Government, which reads usage and estimated cost across organizations through the Analytics API. A request that covers excluded organizations fails with `organization_excluded` or `all_organizations_excluded`.

To read the other organizations, Kwame can name them in `organization_ids[]` or add `allow_excluded_organizations=true`:

```http
GET https://<claude-for-government-host>/gateway-api/v1/organizations/analytics/cost?starting_at=2026-10-01T00:00:00Z&ending_at=2026-11-01T00:00:00Z&group_by[]=organization_id&allow_excluded_organizations=true
x-api-key: <your-tenant-usage-key>
anthropic-beta: analytics-usage-cost-2026-08-24
```

An excluded organization's usage isn't in `data`, so a missing row doesn't mean zero. With `organization_ids[]`, any organization he doesn't name, such as one created later, is left out without an error.

To read every organization, a tenant administrator chooses **Must use this value** for **Tenant usage keys** on the tenant Config page and saves.